**Q: We use on-demand runners. Once the Agent Proxy is in, what network rules does the orchestrator get? Proxy-only, like the runners?**

No, the orchestrator has its own rules. In a Claude Code self-hosted Agent Proxy setup (public beta), the orchestrator for on-demand runners needs outbound access to the Anthropic API on port 443, to DNS, and to whatever your platform needs to start runners. If you limit its egress, block other destinations.

Inbound, allow only its health port, from probes and monitoring. That port is 8080 unless you set `--health-port`. Block other inbound traffic. These rules apply whether the orchestrator runs on a VM or in a pod.